Mirela maintains a payments service and installed a Claude Code plugin last week so that Claude would check its own edits for vulnerabilities. Today Claude changed six files, and she saw no security findings and no sign that any review ran. She cannot tell whether the code is clean or the checks never started.

The plugin is security-guidance, and it keeps a record for this case. It writes runtime diagnostics to `~/.claude/security/log.txt`, which is the first place to look when its reviews are not appearing:

```bash
cat ~/.claude/security/log.txt
```

While reading it, Mirela can keep the common causes of a skipped review layer in mind: a directory that is not a git repository, a session with no Anthropic authentication and no third-party provider configured, or a `security-patterns.yaml` file that is ignored because PyYAML is not importable.